**Q: Beyond PD-1 itself, which real PD-L1 binders did the Binder Gauntlet back-test put through its screen?**

Seven, in three formats, all taken from public entries. The back-test of Anthropic's Binder Gauntlet skill included one single-domain antibody, KN035 (PDB 5JDS), which is the PD-L1-binding domain of envafolimab. It included the variable regions (Fv) of four antibodies, drawn from their PD-L1 co-crystal entries: atezolizumab (PDB 5X8L), durvalumab (5X8M), avelumab (5GRJ) and BMS-936559 (5GGT). The last two were published de novo binders, DBL1_03 (PDB 7XYQ) and DBL2_02 (PDB 7XAD), from Gainza et al., *Nature* 2023. Natural and engineered PD-1 were measured in the same batch as anchor controls.